To log progress on a running Claude batch, or to report how many of its requests worked or failed, read the tallies on the batch object itself. The Message Batches API keeps them under `request_counts`, with entries such as `processing`, `succeeded` and `errored`. This TypeScript SDK snippet, where `messageBatch` is the batch created earlier, picks the relevant numbers by status.

```typescript
const batch = await client.messages.batches.retrieve(messageBatch.id);
if (batch.processing_status === "ended") {
  console.log(batch.request_counts.succeeded, batch.request_counts.errored);
} else {
  console.log(batch.request_counts.processing);
}
```